Prompt engineering, the practice of shaping the instructions given to Claude, applies to multilingual work too. The general prompting techniques in Claude Platform's Prompt engineering overview can be used to improve the quality of output in other languages. They work alongside language-specific practices, which include stating the input and output languages explicitly, submitting text in its native script rather than in transliteration, and considering cultural context.